# Briefing: Tool Controls Shown in the Claude Code Base Action README

`anthropics/claude-code-base-action` installs and runs Claude Code in a GitHub Actions workflow. Its README examples deal with Claude's tools in three places.

**The `--allowedTools` flag.** This flag goes in `claude_args`, the input passed straight to the Claude CLI, and takes a comma-separated list. Entries can be narrow. The pull request review example permits two exact git diff commands and four file tools:

```
--allowedTools "Bash(git diff --name-only HEAD~1),Bash(git diff HEAD~1),Read,Glob,Grep,Write"
```

The same flag can name a tool that belongs to an MCP server. Another example pairs it with `--mcp-config`, the flag that supplies the MCP server configuration, and writes the tool's name as `mcp__server-name__custom_tool`:

```yaml
claude_args: |
  --mcp-config "mcp-config.json"
  --allowedTools "Bash(git:*),Read,mcp__server-name__custom_tool"
```

**The `permissions` object.** This one belongs to the JSON given to the `settings` input. The inline settings example splits tools into an `allow` list and a `deny` list, with `Bash` and `Read` allowed and `WebFetch` denied:

```json
"permissions": {
  "allow": ["Bash", "Read"],
  "deny": ["WebFetch"]
}
```

**The `hooks` object.** Hooks, also part of the settings JSON, are tied to the points before or after a tool executes. The inline settings example defines one under `PreToolUse`, which is an array. Its entry pairs a `matcher` of `"Bash"` with a nested `hooks` array, and the object in that array has `"type": "command"` and a `command` string:

```json
"hooks": {
  "PreToolUse": [{
    "matcher": "Bash",
    "hooks": [{
      "type": "command",
      "command": "echo Running bash command..."
    }]
  }]
}
```

The README describes the action as a thin wrapper that enforces no trust boundaries on its own, and it makes the caller responsible for ensuring that the working directory and prompt are trusted.